**Comparing the Two State Types in the Claude API's Beta Compliance Settings**

An organization updates its Compliance Settings in the Claude API by sending `POST /v1/organizations/compliance_settings`, a beta operation named Update Compliance Settings that shares its path with the `GET` operation for retrieval. Two similarly named types are defined for Compliance Settings: `BetaComplianceSettingsState` and `BetaComplianceSettingsStateParam`. Each is a union, meaning that a value is one of two alternative objects.

| | `BetaComplianceSettingsState` | `BetaComplianceSettingsStateParam` |
|---|---|---|
| Enabled object | `BetaComplianceSettingsStateEnabled` | `BetaComplianceSettingsStateEnabledParam` |
| Its `type` | `"enabled"` | `"enabled"` |
| Default listed | `enabled` | none listed |
| Disabled object | `BetaComplianceSettingsStateDisabled` | `BetaComplianceSettingsStateDisabledParam` |
| Its `type` | `"disabled"` | `"disabled"` |
| Default listed | `disabled` | none listed |

The two unions match in structure. Both offer an enabled alternative and a disabled alternative, and in both the `type` field identifies which alternative a value is. The names follow a pattern as well, since each object in the second union takes the name of its counterpart in the first and adds the suffix `Param`.

Defaults are where the definitions differ. `BetaComplianceSettingsStateEnabled` gives its `type` a default of `enabled`, and `BetaComplianceSettingsStateDisabled` gives its `type` a default of `disabled`. These defaults are attached to the `type` field of each individual object. The two `Param` objects fix their `type` values at `"enabled"` and `"disabled"` respectively and list no default.